**Q: When I can't decide between two ICD-10-CM codes for one diagnosis, isn't it safer to list both? I figured Anthropic's coding skill would do that.**

It does the opposite. The icd10-cm-skill in the Claude for Healthcare plugin says most miscoding happens at the specificity step, and it tells Claude not to hedge on a diagnosis. Sibling codes, candidate alternatives, or a category plus its children must never be listed for the same diagnosis. Claude is told to commit to the single code that the documentation supports.

There is a tiebreaker for your situation. Being torn between two codes for one diagnosis means the documentation is undetailed, and in that case the unspecified code wins.